`variants[].inventory_quantity` is the Shopify field that the social-content-engine skill in Anthropic's small-business plugin uses to decide whether a product gets featured at all. The skill tells Claude to skip anything out of stock, and also anything whose inventory is too thin to survive the post working. Its stated reason is customer complaints: "A sold-out product featured on a Tuesday is a customer complaint on Wednesday."